**Worked Example: A Server That Needs a Picker and a Chart**

Suppose a developer has the MCP Server Dev plugin for Claude installed and wants an MCP (Model Context Protocol) server that lets users choose an item from a searchable list and then view a chart.

She begins by typing:

```
help me build an MCP server
```

That request starts the plugin's guided workflow. The command `/mcp-server-dev:build-mcp-server` would have started it as well.

The workflow belongs to `build-mcp-server`, the plugin's core and entry skill, which runs in five phases. In the first, the skill interrogates her use case, and she describes the list and the chart. In the second it recommends a deployment model from five candidates: remote HTTP, elicitation, MCP app, MCPB and local stdio. The third phase selects a tool-design pattern, the fourth picks a framework, and the fifth scaffolds the project.

Her interface needs match what a second skill, `build-mcp-app`, provides. That skill adds interactive UI to an MCP server, and both searchable pickers and charts are among its capabilities. It also offers form widgets, confirmation dialogs and live-updating status displays, which she could add for other parts of the server. The widgets are rendered directly in chat via sandboxed iframes, so her users would see the picker and the chart inside the conversation.